**Tool names and described capabilities in the PaperOffice plugin: a comparison**

PaperOffice describes its plugin in the Claude marketplace in two ways: a prose account of what Claude can do, and a list of tool identifiers. The company puts the total at more than 300 tools, which it calls a complete documents operations layer, and the listing displays only part of that set by name. Every displayed name begins with `po_`, followed by a family name.

| Family | Examples of displayed names |
|---|---|
| AI-OCR | `po_aiocr_analyze` |
| Anonymization | `po_anonymization_anonymize`, `po_anonymization_pii_detect`, `po_anonymization_redaction_apply` |
| Analytics | `po_analytics_due_dates_get`, `po_analytics_financial_overdue_get`, `po_analytics_audit_center_get`, `po_analytics_overview_get` |
| BI | `po_bi_dashboard_get`, `po_bi_document_stats_get`, `po_bi_trends_get` |
| Compliance | `po_compliance_activate_worm` |

Several described capabilities cover the same subjects as these families. Claude can run AI-OCR, meaning AI text recognition, on print, tables and handwriting. It can redact personal data. It can also get overviews of document volumes, due dates, finances and audit findings.

The prose account reaches further than these five families. It includes importing and classifying documents and managing their versions. It covers translation as well as converting, merging and compressing PDFs. It also lists validation of VAT IDs, addresses, email addresses and phone numbers.

PaperOffice frames the whole toolset as its half of a division of labor, in which Claude provides the intelligence and PaperOffice provides the document infrastructure behind it.